`files.store.azure.account`, `files.store.azure.container`, `files.store.gcs.bucket`, and `files.store.directory.path` each apply to one value of `files.store.backend`, the Files API storage choice on a self-hosted Claude Managed Agents server. None of them has a default.

- `azure`: `files.store.azure.account` (`CMA_FILES__STORE__AZURE__ACCOUNT`) names the storage account, and `files.store.azure.container` (`CMA_FILES__STORE__AZURE__CONTAINER`) names the container in it.
- `gcs`: `files.store.gcs.bucket` (`CMA_FILES__STORE__GCS__BUCKET`) is the bucket name.
- `directory`: `files.store.directory.path` (`CMA_FILES__STORE__DIRECTORY__PATH`) is the path of a directory that already exists.